**How do I put a user into one of my organization's RBAC groups through the Claude API?**

Call the Add RBAC Group Member endpoint, which adds a User to an RBAC Group. The request is a POST to this path:

```
POST /v1/organizations/rbac_groups/{rbac_group_id}/members
```

Put the group's ID in place of `{rbac_group_id}` and send the person's ID as `user_id` in the JSON body. Two limits apply. The endpoint belongs to the RBAC Groups API, which only Claude Enterprise organizations can use. It also can't change groups that an identity provider provisioned (source type `"scim"`), because the membership of those groups cannot be modified via the API.